**Q: How do I set up a fair speed trial of a newer Claude model without touching production?**

Treat the trial as a small migration. The candidate Claude model can have breaking changes relative to the one you run now, and those need to be applied before you time anything. Make the changes in a test runner or behind a flag, which lets the candidate run the way it would ship while production traffic stays on the current model. Do this for each candidate, then compare them on your eval in seconds per completed task, with output tokens per task beside the timings.

The full migration comes afterward and applies to one model only: the one you decide to move the application to.